A dataset may need cleaning and reshaping, then a check for outliers, a cross-tabulation, or a time-series analysis, and finally some charts. Claude can do each of these on your data files through Claude Cowork, the agentic feature on Pro, Max, Ultra, Team, and Enterprise plans. The code Claude writes for a cloud session runs in an isolated environment on Anthropic's servers, separate from your computer and network.